A math tutoring app has two wishes: students should see how Claude worked toward an answer, and a one-line indicator should run while Claude is still pondering a hard problem. The developer's first idea was progress updates, the short notes Claude writes between tool calls.

Progress updates are the wrong match for both wishes. They are not reasoning, and their beta display setting on the Messages API (`thinking.display` set to `"updates"`, sent with the `thinking-display-updates-2026-08-18` beta) leaves reasoning blocks empty.

Claude Platform has two other options. Showing a summary of the thinking is the choice when the reasoning should be visible too, which covers the first wish. Thinking titles are the choice for a status line while Claude thinks, which covers the second. Progress updates suit a different need: a status line for each tool-calling step with the reasoning hidden.